**A teammate told me cloud sandboxes are open to everyone, but running Claude Managed Agents sandboxes on our own servers needs an approved beta application. True?**

Your teammate is mistaken about the second half. Claude Managed Agents is in beta, but no application is needed for either sandbox type: the Anthropic-managed cloud sandbox or a self-hosted sandbox on your own infrastructure.

One condition applies equally to both: your organization must not have HIPAA readiness enabled. Beyond that, you need credentials for the Claude API or for a cloud platform that offers Managed Agents, plus a beta header on each request to a Managed Agents endpoint. An access request is needed for MCP tunnels and dreaming, two features in a more limited research preview.